Installing fonts is optional when applying Anthropic's brand styling, because an environment that lacks Poppins and Lora gets substitutes automatically: headings switch to Arial and body text switches to Georgia. Where system-installed copies of Poppins and Lora exist, those are used, and pre-installing them is advised for best results. This behavior is described under "Font Management" in the brand-guidelines skill from Anthropic's anthropics/skills repository.